**`MCP server "example" may not have been saved` (Claude Code)**

This Claude Code error comes from `claude mcp add` or `claude mcp add-json` when the Model Context Protocol (MCP) server goes into the `user` or `local` scope and Claude Code can't read `~/.claude.json` back to confirm the write. It doesn't mean the add failed: the entry may or may not be on disk. The parentheses after `to confirm the change` hold the reason:

```text
MCP server "example" may not have been saved: /home/user/.claude.json could not be read to confirm the change (EACCES: permission denied, open '/home/user/.claude.json'). Run `claude mcp get example` to check, then add the server again if it is missing.
```